**Glossary for removing part of a Claude Enterprise MCP tunnel**

**Install.** One copy of the tunnel stack on a cluster or host. A tunnel can have several, and removing one of them leaves the tunnel and its connectors in place.

**Last install.** The only install a tunnel has left. The single-install removal steps don't cover it, and you remove the tunnel instead.

**First host.** On Docker Compose, the host that was set up first. When setup issues the server certificate, only this host renews it.

**Added host.** A later Docker Compose host that uses the first host's server certificate and certificate authority (CA). In the CA fingerprint record made before a removal, it receives each fingerprint of the first host whose certificate it uses.

**Moving the CA.** Turning an added host into the first host. It is needed only when a first host leaves and added hosts that use its certificate stay. Copy everything in the first host's `data/` except `connect-token`, with the same owner and mode. Delete any transfer copy and keep your backup of `data/`. Then move the daily renewal to that host and create both containers again there.

**Partway through a CA replacement.** A state in which an install's record holds the old CA's fingerprint from your records plus any new one that the fingerprint command prints.

**Still-served CA.** A CA that is served after a return to the old CA, or by an install that prints nothing. It belongs in the record too.

**CA revocation.** An Owner's action under **Certificates**. Requests fail immediately on any install that still uses the revoked CA, and the failures last until an Owner adds it again or you replace it.